**Q: How would I keep Claude Code from ending its turn while tests fail, without trapping it in a loop?**

Use a Stop hook, which runs automatically when Claude finishes its turn. In the example from Anthropic's April 7, 2026 Claude Code subagents guide, the Stop event fires at that moment and a script at `.claude/hooks/check-tests.sh` runs the test suite. If tests fail, the script returns JSON with `decision: "block"` and a `reason`. Claude Code reads that output, doesn't let Claude stop, and feeds the reason back into the conversation as an instruction to keep working. Loops are prevented by a `stop_hook_active` guard at the top of the script: if Claude is already continuing because of a previous stop-hook block, the script lets it exit.